A contractor writing a cleanup job for a charity sees a mix of failures when disconnecting Slack rooms from Claude and needs to know which ones matter. The job calls Remove Slack Channel, a Claude Tag endpoint in Anthropic's beta Organization API:

```
DELETE /v1/organizations/claude_tag/slack_channels/{id}
```

A 404 on a second attempt is expected. The channel's identifier starts returning 404 as soon as the first removal returns, even though some deletion continues in the background, so repeating the call gives 404.

A 400 means the removal was refused. A group direct message returns 400. So does a channel holding configuration that this API does not manage. A channel whose `enabled` setting still resolves to `true` also gets 400, with the error code `slack_channel_enabled`.